**Trusted device enrollment: can I see phone vs. browser, and how the user proved identity?**

Yes, from two fields on the `trusted_device_enrolled` activity in the Compliance API feed (`GET /v1/compliance/activities`). A trusted device is one the user can use to confirm their identity for sensitive actions.

`platform` reports the kind of client the enrollment request came from. Its seven values are `"android"`, `"claude_in_slack"`, `"desktop_app"`, `"ios"`, `"unspecified"`, `"web_claude_ai"` and `"web_console"`.

`enrollment_method` reports how the user confirmed their identity when enrolling the device, and it is one of `"oauth"`, `"session"` or `"unspecified"`. Both fields include `"unspecified"`, so handle that value in any report that groups enrollments by client or by method.